**`Marketplace "<name>" is added but ignored`**

This Claude Code message concerns a marketplace (a catalog of plugins) that has an entry in `~/.claude/plugins/known_marketplaces.json`. Claude Code validates entries whenever it reads that file, and this entry failed, so neither the marketplace nor the plugins installed from it load. To see the reason and the fix for each affected plugin, run this in your shell:

```shell
claude plugin list
```

Inside a session, the **Errors** tab of the `/plugin` panel shows the reason, with the fix on the following line.